**I keep guessing URLs with "cost-optimization" in them. What's the real address of Claude's cost page?**

The slug doesn't match the title. On Claude Platform, the Cost Optimization page uses `optimizing-for-cost-and-intelligence` and lives under the models path:

`https://platform.claude.com/docs/en/about-claude/models/optimizing-for-cost-and-intelligence.md`

Once there, you get comparisons of cost per task across effort levels and across models. It also covers measured cost levers, the savings from caching and from batching, budget controls and multi-model guidance. Don't confuse it with the Pricing page, `https://platform.claude.com/docs/en/about-claude/pricing.md`, which is the place for the current rates per million input and output tokens.